**Do `isSynthetic: true` messages get their `uuid` echoed back in the TypeScript Agent SDK? I remember seeing nothing on those turns.**

What you remember matches older releases. Before Agent SDK v0.3.265, synthetic turns echoed nothing. From v0.3.265 on, a turn started by a message you sent with `isSynthetic: true` answers that message at first, and `user_message_uuid`, the field naming the message being answered, carries its `uuid`, provided you set one.

That binding can change during the turn. If Claude Code picks up one of your regular messages (one without `isSynthetic: true`) between tool calls, the turn answers the picked-up message from that point on. Your matching code should therefore allow a turn that began on a synthetic message to end up answering a regular one.